**Triggering each modern MCP error class locally**

To see real HTTP failures with JSON-RPC error bodies in the MCP Inspector's Network and Protocol tabs, call the tool that matches the modern-era (2026-07-28) error you want. Code `-32020` comes from `trigger_header_mismatch`, `-32021` from `trigger_missing_capability`, and `-32022` from `trigger_unsupported_version`, each with HTTP 400. For `-32601` with HTTP 404, use `trigger_method_not_found`. One config in the Inspector repository serves all four, run from the repo root after the test servers are built:

```bash
node test-servers/build/server-composable.js --config test-servers/configs/modern-network-http.json
```